Thinking on Claude Opus 5 is on by default. It can be turned off only at effort levels up to `high`, where effort is the model's main control. The setting that disables it looks like this:

```
thinking: {"type": "disabled"}
```

When that setting is sent with effort at `xhigh` or `max`, the request fails with a 400 error. Anthropic warns that this breaks code written for Claude Opus 4.8.